**`processWrapper` in Claude Code**

`processWrapper` is a Claude Code setting that runs Claude Code's background processes through a corporate launcher. It applies on macOS and Linux. The key has user-or-managed scope: it can be set in user settings at `~/.claude/settings.json` or in the managed settings an organization deploys. Project settings (`.claude/settings.json`) and local settings (`.claude/settings.local.json`) are not valid places for it.